An engineer on a restaurant menu-translation service has her homepage at `https://www.example.com`, one redirect URI on `auth.example.com`, and another on `localhost` for development. She asks which of them stands between her and opening the app to paying restaurants.

For a Linked billing app, part of the Claude Platform OAuth beta, neither URI does. Each redirect URI must be on the homepage's hostname with any leading `www.` removed, here `example.com`, or on a subdomain of it, so `auth.example.com` passes. Local redirect URIs on `localhost`, `127.0.0.1`, or `[::1]` are exempt. A second exception applies when domains her organization has already proven cover the homepage and every non-local redirect URI: the URIs then needn't be on the homepage's domain. What can stop her is client authentication, because the Claude Console won't publish the app until it is set up.